**I see `relay authenticated` in the log, so can I mark our Claude Enterprise MCP tunnel as verified?**

Not yet. That line in the tunnel client's log shows that Anthropic accepted the connect token, but it doesn't prove that the tunnel is connected now, or that the domain and certificate are correct. When a server has a connector, test the tunnel with a real tool call: have a member of your organization ask Claude to use one of the connector's tools, then look for the request in the proxy log. For a research preview tunnel in claude.ai, these steps need release 3.0.0 or later.